`claude-lock.json`, the lockfile that `ant apply .` writes in the `webhook-demo/` directory of anthropics/claude-quickstarts, contains the ID of the demo's self-hosted environment. That ID has the form `env_...`, and a webhook-started provider needs it. This `jq` command prints it:

```sh
jq -r '.resources["./environments/webhook-demo.yaml"].id' claude-lock.json
```

The next step is the README of the provider being deployed. Each provider's README explains where the `env_...` ID goes and how to start a test session.